To smoke-test Claude Sonnet 5.6 from Python, a developer needs a Messages API call that passes the model's request rules, reports why generation stopped, and displays only text. Leaving `thinking` out is allowed, and effort goes in `output_config`. The stop reason comes from `response.stop_reason`, and a loop over `response.content` keeps blocks whose type is `"text"`. The `anthropic.Anthropic()` client and `client.messages.create` cover all of this:

```python
client = anthropic.Anthropic()

response = client.messages.create(
    model="claude-sonnet-5-6",
    max_tokens=4096,
    messages=[{"role": "user", "content": "Explain how message queues work"}],
    output_config={"effort": "medium"},
)

print(f"Stop reason: {response.stop_reason}")
for block in response.content:
    if block.type == "text":
        print(block.text)
```